**Spotting a refusal and switching models: which guide shows it?**

Noticing that a request was refused and then handing it to a different model are the two skills behind refusal handling. A developer who needs to see both demonstrated for Claude Fable 5 will find them in the Claude cookbook. The relevant guide shows how to detect the refusal and how to fall back to another model, whether on the server or in the SDK. Its title is "Classifier fallback and billing for Claude Fable 5."